**Q: I finally have a deal prep routine with Claude that I like. Do I need to paste the same long prompt before every call?**

No. Turn the routine into a Skill, which packages the workflow for reuse. Instruct Claude to create a skill based on your preferred process, and include how you want the data pulled, analyzed and formatted. From then on, each time you request a sales prep artifact (the briefing you scan before a call), Claude automatically conducts the research and analysis using new data. For example:

```
Create a skill from this sales prep process, including how I want deal
data pulled, analyzed and formatted.
```